Something looks inconsistent on the screen of a developer at a music-lesson booking site. She has just stopped the agent that reschedules classes, and its label reads **Pausing…**, but each session underneath says **Idle**. A minute later the agent reads **Paused** and the sessions still say **Idle**. She wonders whether to send the request again.

This display is a known behavior. The console on a self-hosted Claude Managed Agents server can show an agent's sessions as **Idle** even when it labels the agent **Pausing…** or **Paused**, so an **Idle** session doesn't mean that the pause failed. To confirm the result, she retrieves the agent with the Python SDK and looks for a `status.type` of `paused`:

```python
client = Anthropic()

agent = client.beta.agents.retrieve("agent_local_011CYm1BLqPXpQRk5khsSXrs")
print(agent.to_dict().get("status"))
```